**We run the Claude apps gateway with several upstreams, and one of them should serve only certain teams. My worry is failover: if another upstream goes down, could everyone else get routed to the restricted one?**

No, provided you restrict it with the `groups` list. Claude Code 2.1.314, released October 30, 2026, added `groups` as an optional list on Claude apps gateway upstreams. You put identity provider (IdP) groups in it, and the gateway sends only developers who belong to those listed groups to that upstream. The limit holds on failover too, so a developer outside the listed IdP groups is not sent there when requests fail over.